When a macOS app moves to a newer Zoom Meeting SDK version, its controller/delegate contracts should be tested again, and the SDK package it depends on should be pinned to an exact version. That advice comes from the macOS versioning and compatibility reference in the Zoom plugin for Claude, which is published in the partner-built folder of Anthropic's knowledge-work-plugins repository.